False alarms from `prefix_diff.py`, the preserved-thinking diff script for Claude API requests, stem largely from a gap: it generally doesn't know which models read each other's thinking blocks. It flags the first model switch, and a return that replays new blocks from the other model, even where the API accepts them. Confirm those two with the probe. It can also flag a pair whose only difference is `role: "system"` messages omitted for a model that doesn't accept them, and that is not a finding.